**700,000 presentations and assets a day**

Over 50 million users producing 700,000 presentations and assets daily is the scale reported in one listing in Powered by Claude, the claude.com directory of businesses that use Claude. The product covers four kinds of output: presentations, websites, social media and documents. Described there as an "AI design partner," the product behind these self-reported figures is Gamma.